An engineer building a note-taking bot for Zoom needs it to react at three moments: while it connects, once it is inside the call, and when the call finishes. In the Zoom plugin's Meeting SDK Linux reference (anthropics/knowledge-work-plugins), `MeetingServiceEventListener` implements `IMeetingServiceEvent` from `meeting_service_interface.h`. Its constructor takes three callback functions, and one method chooses among them:

```cpp
void onMeetingStatusChanged(MeetingStatus status, int iResult) override {
    if (status == MEETING_STATUS_CONNECTING) {
        if (onMeetingJoined) onMeetingJoined();
    }
    else if (status == MEETING_STATUS_INMEETING) {
        if (onInMeetingCallback) onInMeetingCallback();
    }
    else if (status == MEETING_STATUS_ENDED) {
        if (onMeetingEnded) onMeetingEnded();
    }
}
```

The joined callback fires on `MEETING_STATUS_CONNECTING`, the in-meeting callback on `MEETING_STATUS_INMEETING`, and the ended callback on `MEETING_STATUS_ENDED`. "Joined" therefore corresponds to the connecting status in this listener. The reference warns that methods and types may vary by SDK version, and that the SDK headers are authoritative.